**Decision guide: which skill of the Mercado Pago plugin fits the job**

Mercado Pago is a plugin in the Claude marketplace that gives Claude Code a toolkit for Mercado Pago integrations. One agent in the plugin routes to four skills, and each skill answers a different kind of need.

*Is the job to build an integration?* That belongs to mp-integrate, a wizard for ten products: Checkout Pro, Checkout API, Bricks, QR Code, Point, Subscriptions, Marketplace, Wallet Connect, Payouts and SmartApps.

*Does an older Instore integration need to move?* The same skill applies, because mp-integrate also handles migration of legacy Instore integrations to the Orders API.

*Is the job to receive webhooks, or to troubleshoot them?* The matching skill is mp-webhooks. It provides a scaffold, meaning starter code, for a webhook receiver that is validated with HMAC (hash-based message authentication code), and it provides diagnostics as well.

*Is test material missing?* Test users, credentials and test cards are the subject of mp-test-setup.

*Does the work need checking?* Quality and security checks come from mp-review.

| Need | Skill |
|---|---|
| Product integration wizard | mp-integrate |
| Legacy Instore migration to the Orders API | mp-integrate |
| HMAC-validated receiver scaffold and diagnostics | mp-webhooks |
| Test users, credentials, test cards | mp-test-setup |
| Quality and security checks | mp-review |